**Default of Allow members to add previous Claude Science app work on Enterprise**

For Enterprise organizations, **Allow members to add previous Claude Science app work** mirrors what the admin chose in the standalone Claude Science app, or is off if no choice was made, until the admin first goes through **Set up**. Inside **Set up** it's on by default, so an admin who wants it off must change it there. Enterprise organizations with HIPAA or FERPA compliance, customer-managed encryption keys (CMEK), zero data retention for Claude Code, or a data and compliance configuration that isn't supported yet follow different rules.